A backend developer at a newsroom needs her bot to post only for conversations it started itself, even though other people in the Anthropic workspace can read and write session labels.

The Slack × Claude Managed Agents bridge in Anthropic's claude-quickstarts repository signs each route. At kickoff, `src/agent.ts` stores `slack_route_sig` in the session's metadata. It is an HMAC (a keyed signature) over the session ID, channel and thread, keyed by a secret derived from `SLACK_SIGNING_SECRET`, which never leaves the bridge. Before posting anything, `src/managed-agents-webhook.ts` recomputes the value and compares it in constant time.

She considers signing just the channel and thread, but the session ID is included on purpose. Metadata is readable by the same people who can forge it, so a signature over the route alone could be copied onto another session.